# Decision Guide: Anthropic Skill or Custom Skill?

Agent Skills in the Claude API are packaged folders of instructions, scripts, and resources that Claude uses through the code execution tool. They come from two sources, and the choice between them depends on whether Anthropic already offers what you need.

**Choose an Anthropic Skill when one of the pre-built options covers the job.** The IDs are `pptx`, `xlsx`, `docx`, and `pdf`, and you reference them with `"type": "anthropic"`. All users can call them, and Anthropic handles their maintenance.

**Choose a custom Skill when you have your own instructions, scripts, or resources to package.** You upload and manage it through the Skills API, and it stays private to your workspace. Its `type` is `custom`, and its ID is generated, in a form like `skill_01AbCdEfGhIjKlMnOpQrStUv`.

| Question | Anthropic Skill | Custom Skill |
| --- | --- | --- |
| Who manages it? | Anthropic | You, through the Skills API |
| Who can use it? | All users | Your workspace only |
| What does a pinned version look like? | A date, such as `20251013` | A version ID, such as `skver_01AbCdEfGhIjKlMnOpQrStUv` |
| Is `latest` accepted as the version? | Yes | Yes |

Integration effort is not a deciding factor. Both kinds need code execution, use an identical `container` structure in the Messages API, and share the same execution environment.

To see what is available before deciding, call the List Skills endpoint. It returns Skills from both sources, and its `source` parameter narrows the results to one of them.